**A file list that has both old and new pagination fields**

The plain stable list response of the Files API is `{ data, next_page }`, and there `before_id` and `after_id` return a 400 error. One case mixes the two styles: `GET /v1/files` returns `next_page` together with `has_more`, `first_id` and `last_id`, and it takes `before_id` and `after_id` as long as neither `page` nor `ids[]` is also used. This happens for requests carrying `anthropic-beta: managed-agents-2026-04-01` and not `files-api-2025-04-14`. Newer Managed Agents beta versions get only the plain shape.